An application may want to show a summary of Claude's thinking, or it may have no use for that text. The Messages API covers both cases with one setting. For a summary in the `thinking` field of each `thinking` block, choose `"summarized"`; for an empty field, choose `"omitted"`. The chosen value goes in `display`, inside the request's `thinking` parameter, and it can accompany either the `"adaptive"` or the `"enabled"` type:

```json
{"thinking": {"type": "adaptive", "display": "omitted"}}
```